**What `disableDesktopLocalSessions` does to work in progress**

`disableDesktopLocalSessions`, the Claude Desktop on 3P (third-party) key that turns off Code sessions running on the device, also affects work already under way. A local Code session that is running ends at its next message or later, and it cannot be resumed. Code routines set to run on the device are held for as long as the key is set.